Over stdio, a Model Context Protocol (MCP) client gets no HTTP status code for each request, so it cannot use one to decide when to fall back. That gap matters to a client that handles two kinds of server: modern ones that rely on per-request `_meta` and legacy ones that expect the `initialize` handshake. Specification version 2026-07-28 recommends, at the SHOULD level, that such a client open with a probe, and the probe to send is `server/discover`.